**Q: If we hook our Attentive account up to Claude, we get every channel and feature right away, correct?**

Not necessarily. The Claude marketplace listing for the Attentive plugin states that the available channels and features depend on your Attentive account and on the capabilities enabled for it. The Attentive MCP server, which links that account to Claude and other AI assistants, therefore offers what your own account supports. Within those limits, the listing says that marketers can build, launch and analyze messaging programs by describing what they want in plain language. It names SMS, RCS, push and email as content types for campaigns, but which of those channels a given team can use is determined by its account and enabled capabilities.